Anything, the software startup whose Claude-powered agent builds apps for non-technical people, saw its users create more than 800,000 apps in the five months before Anthropic's customer case study on the company. Many of those users had never written code, the case study reported. The agent behind these builds runs on Claude and the Claude Agent SDK, a set of tools for building agents on top of Claude Code.